The fsi-strip-profile skill makes the bottom-right quadrant of a strip profile's first page depend on whether the company is public or private. For a public company, the quadrant holds a one-year stock price chart plus the top shareholders. For a private company, it holds recent developments or ownership and M&A history. The skill creates company profile slides for pitch books, deal materials and client presentations, and it is part of the investment-banking plugin in Anthropic's anthropics/financial-services GitHub repository.